**Why a fast lead-response skill needs a list of known mistakes**

When a skill works quickly and unattended, its errors can reach people before anyone has a chance to catch them. In lead handling, the cost is a lost prospect or a damaged reputation. Anthropic addresses this risk with a written catalog of failure modes, such as offering a calendar slot that isn't free or burying the hot lead. That catalog is the gotchas reference of the speed-to-lead skill, part of the Small Business plugin in the anthropics/knowledge-work-plugins repository on GitHub.